A travel-planning assistant in Ruby lets Claude call a flight-search function. Its developer wants a debug console that shows everything coming back during a response, including activity around the function call, and finds that a loop over text pieces is too narrow a view.

The Claude API Ruby SDK exposes this through `stream.each`. On a new stream created with `tools:`, the parameter that passes tool definitions to Claude, `stream.each` yields the raw events plus helper events. One helper event class is `Anthropic::Streaming::InputJsonEvent`, which carries a fragment of tool input.

```ruby
stream = client.messages.stream(
  model: :"claude-opus-5-6",
  max_tokens: 64000,
  tools: tools,
  messages: [{ role: "user", content: "Find flights to Lisbon" }]
)

stream.each do |event|
  puts event.class
end
```

Here `tools` is the app's own list of tool definitions. Both kinds of event pass through the same block, so code that wants one kind filters with `event.is_a?`.